`on-work.sh`, the script that runs the worker for each claimed session in the anthropics/claude-quickstarts OpenShell demo for Claude Managed Agents, names each sandbox after the last 15 characters of its session ID. It also labels the sandbox with the whole ID. With the session ID in `$session`, the label locates the sandbox, and the second command shows NVIDIA OpenShell's network decisions for it:

```sh
sandbox=$(openshell sandbox list --selector "session=$session" --names)
openshell logs "$sandbox" --source sandbox -n 500 | grep -E 'ALLOWED|DENIED' | grep -v SSH:
```